While drawing the architecture for a warehouse inventory assistant, an engineer has to label which company handles the prompts and replies. She assumed that buying Claude through an AWS account means only AWS processes them, and she sees more than one way to use Claude through AWS.

The answer depends on the offering. On Claude Platform on AWS, Anthropic operates the stack and is the data processor for inference inputs and outputs, meaning the prompts and the model's responses. AWS processes billing and identity metadata there. On Amazon Bedrock, AWS operates the inference stack and is the data processor.

A developer who needs AWS as the sole data processor should therefore use Claude in Amazon Bedrock (`bedrock-mantle`), which serves the Messages API at `/anthropic/v1/messages`. Its features follow the Amazon Bedrock release schedule, whereas Claude Platform on AWS typically gets features the same day as the Claude API.